Preserved thinking is the Claude API feature under which the API checks certain edits to conversation history. It is relevant to any application whose code changes history that has already been sent, since such code may need migrating to preserved thinking. The check concerns particular kinds of edit, so confirm which ones are checked before planning the migration. Editing sent history has a second consequence as well: it can restart the prompt cache.